Several applications call the same remote inventory server, and Sofia, the administrator who runs it, cannot tell from her logs which application or release sent a misbehaving request. She has thought about asking each team to add a custom label.

The Model Context Protocol (MCP), version `2026-07-28`, already has fields for identity. A client identifies itself in the request's `_meta`:

```json
"io.modelcontextprotocol/clientInfo": {
  "name": "example-client",
  "version": "1.0.0"
}
```

The server identifies itself in the result's `_meta`:

```json
"io.modelcontextprotocol/serverInfo": {
  "name": "example-server",
  "version": "1.0.0"
}
```

Both fields provide identification and versioning information for display, logging and debugging. Sofia can log the `name` and `version` from `clientInfo` with each request, and the application teams can log `serverInfo` from the results they receive. Clients should send `clientInfo` unless configured not to, so some requests may arrive without it.